**Q: What goes in a starter `values.yaml` for a Claude Enterprise MCP tunnel on Helm? Where do I paste the tokens?**

You don't paste them there, because the file contains no token. It holds the tunnel ID, the tunnel domain, the names of the Kubernetes Secrets that store the tokens, and your routes:

```yaml
tunnel:
  id: tnl_01...
  domain: abc123.tunnel.anthropic.com
  connectTokenSecret: tunnel-connect
certificates:
  setupTokenSecret: tunnel-setup
gateway:
  config:
    routes:
      docs: http://docs-mcp.example.corp:8080
      search: http://10.0.12.7:9000
```

Replace the sample ID and domain with the values that an Owner copies from the tunnel's page in claude.ai. `tunnel-connect` names the Secret for the connect token, and `tunnel-setup` names the one for the setup token, which works through the beta tunnel certificate API. Each entry under `gateway.config.routes` maps a route name to a server's internal URL.